A product manager at a brokerage is preparing two sets of instructions for Claude: one for brainstorming newsletter topics and one for a delicate file conversion that breaks if a step is skipped. He can't decide how detailed each should be.

The skill-creator skill in Anthropic's financial-services repository covers this under the principle "Set Appropriate Degrees of Freedom." A skill is a package of instructions and resources for Claude, and the guide says its level of specificity should match the task's fragility and variability. It pictures Claude exploring a path: a narrow bridge with cliffs needs specific guardrails, which the guide calls low freedom, while an open field allows many routes, which it calls high freedom. The file conversion is the bridge, so it gets tight, exact instructions. Newsletter brainstorming is the field, so loose guidance is enough.